**Q: Our team is picky about commit message format. Can Claude Code do commits for me, or will it write generic messages I have to redo?**

Claude Code can run `git` on your behalf, with approval, and it matches the commit conventions already present in your repository. That means its messages follow the style your team has been using. A prompt for this looks like:

```
Stage my changes and write a commit message that follows our existing style.
```

Claude stages the changes and writes the message to fit the existing pattern. Check the changes before you commit them, since your git history stays untouched only until a commit is made, and up to that point `git checkout` will undo an unwanted edit.